A platform engineer supports a third-party (3P) Claude Desktop deployment. After an update, colleagues forwarded screenshots of a prompt asking them to approve where they sign in for inference, and he wanted to spare several hundred people that decision.

Claude Desktop v1.26832.0 (2026-08-06) added the settings that decide where users sign in for inference to the one-time bootstrap consent prompt, in which a user approves settings delivered by a bootstrap configuration server. The settings added were:

- the Azure AI Foundry Entra tenant and client;
- Bedrock IAM Identity Center;
- the Vertex OAuth client and workforce identity;
- gateway OIDC.

The engineer can accept these for everyone in advance by setting `trustBootstrapDelivery` to `true` in the device-management profile.